If a GitHub Enterprise Server instance relies on a self-signed or private certificate authority, the Owner connecting it to Claude Code pastes the CA certificate into an optional field. The Owner also supplies the hostname, for example `github.example.com`, and labels the connection with a display name of at most 20 characters. All three entries belong to the guided setup on Team and Enterprise plans.